Halima inherited a document-summarizing service from a colleague who left. Some monitoring code is already in it, but she cannot tell which steps belong inside which, or how many tokens each model call consumes. She would like help that begins with what is already there.

The Langfuse plugin for Claude Code includes a guided instrumentation workflow for this. Langfuse is the open-source LLM engineering platform for tracing, prompt management and evaluation. The workflow assesses a project's current setup, which suits Halima's half-finished monitoring. It adds three things: proper span hierarchy (the nesting of traced steps inside one another), token tracking, and PII masking, where PII means personally identifiable information. With the plugin installed, Halima can type "Set up Langfuse tracing in my project" in Claude Code.